**A vet clinic's follow-up chat, months later**

Pet owners message a veterinary clinic's aftercare assistant right after a surgery, and some write again months later about the same dog. The developer moved these chats onto Message Threads in the Claude API and assumed that a conversation, once begun, would stay open forever.

That assumption does not hold. A thread is finite in two ways: particular things end it, and rules govern how long one lasts. Replay is also part of how threads work, so it belongs in the design alongside those endings.

Before launch, the developer should look up three points in the Message Threads documentation on platform.claude.com: what ends a thread, its lifetime, and replay. The aftercare app then needs a path for the owner who returns once the earlier thread is over.